Pigment is a connector listed in the Claude marketplace. It links Claude to a user's Pigment workspace so that the business data held there can be analyzed without leaving Claude. The listing sums up the connector's job in three words, "Analyze business data", and offers an "Add to Claude" link for adding it.